# Worked Example: A California Candidate Starts a Session

A student sitting for the California bar runs `/law-student:bar-prep-questions`, a skill in the Law Student plugin of Anthropic's claude-for-legal repository. As the skill describes it, California does not give the Uniform Bar Exam (UBE). Its exam consists of the GBX, a Performance Test, and essays on California-specific subjects: Community Property, CA Civil Procedure/Evidence distinctions and CA Professional Responsibility.

Because this student faces a state-specific exam day, the skill directs Claude to weight some sessions toward state content and to ask:

> You're sitting for California. Do you want this session to be (a) MBE-style federal/majority rule, (b) California-specific essay subjects (Community Property, CA Evidence, CA PR, CA Civ Pro), or (c) mixed?

Silently picking one option is not allowed. The student answers "mixed," so the instructions call for a mix with each question labeled `[MBE / UBE default]` or `[CA-specific]`. No answer at all would lead to the same result.

Suppose a question turns on professional responsibility. The MPRE tests the ABA Model Rules, while California tests its own Rules of Professional Conduct, and the two diverge on confidentiality, conflicts and fees. If they produce different answers here, the explanation has five parts:

1. The correct answer.
2. Why it is right under the UBE/majority rule.
3. A "Your jurisdiction (CA) diverges" block with the California rule and the answer under it.
4. An "On the bar exam" note.
5. A one-line "Rule to remember" flagging the split.

The fourth part tells the student that the MBE and MEE portions default to the UBE/majority rule unless the question says to apply state law. A state-specific essay day defaults to the jurisdiction's rule, so the student should check the call of the question.